# Glossary: terms for winding down a Claude Tag channel in Terraform

These terms come up when you end or restrict Terraform's handling of a Slack channel in Claude Tag. Anthropic's Terraform provider does the work through the Claude Tag API, a beta offered to Claude Enterprise organizations only.

**`removed` block.** A block that takes the place of a resource block when Terraform should stop managing a channel that stays in Claude Tag. The resource address goes in `from`, and a nested `lifecycle` block carries `destroy = false`. Running `terraform apply` puts it into effect.

```hcl
removed {
  from = anthropic_beta_claude_tag_slack_channel.incidents

  lifecycle {
    destroy = false
  }
}
```

**`anthropic_beta_claude_tag_bundle_target`.** The resource that attaches a Claude Tag Bundle. The Bundle is detached when the resource is destroyed. To preserve an attachment while releasing a channel, replace this resource with its own `removed` block that sets `destroy = false`.

**Inherited value.** A value that applies when a channel doesn't set its own, such as the workspace's value. Claude can be on in a channel purely by inheritance.

**Refused removal.** The usual API response to an attempt to remove a channel while Claude is on in it, and an inherited "on" counts. For that reason the first of a removal's two applies sets `enabled = false` in `settings`, along with `deletion_protection = false` on the resource. Removal itself can't be undone.

**Restricted compliance configuration.** The exception to that refusal. With one, removal works while Claude is on, and `enabled` should not be changed.

**Read-only mode.** A Claude Tag mode that stops most manual edits to settings before they happen. It pairs with Terraform, whose next apply would undo most of those edits anyway.